A developer is filling in an internal feature sheet for a translation-file editor that her team plans to build on Claude. For each capability, the sheet has two columns: where it runs, and what data retention option it qualifies for. The row for letting Claude read and change the files is still blank.

That capability is the text editor tool on Claude Platform, named `str_replace_based_edit_tool` in Messages API requests. It is eligible for zero data retention, abbreviated ZDR. The eligibility carries a condition that belongs on the sheet: restrictions apply to Covered Models, so she should check whether her chosen model falls in that group. For the other column, the tool is client-side and runs in her team's environment, where their application performs the file reads and edits that Claude requests.